**Q: Am I right that the math-olympiad skill puts a short proof through an extra test by generalizing it and hunting for small counterexamples?**

Yes. For a short proof, the math-olympiad skill in Anthropic's anthropics/claude-plugins-official repository tells Claude to extract the general lemma, meaning the general statement behind the argument, and then to try 2×2 counterexamples against it.

A counterexample to the general form doesn't end the work. If the general form is false, Claude has to find what is special about the specific instance in the problem, which the skill stresses as "THIS instance". The rule is the third of the skill's "five things that change outcomes".